**How to apply to offer a constrained cyber product on Claude**

These steps cover applying through Anthropic's Cyber Verification Program (CVP) to offer a constrained product built on Claude.

1. **Confirm the product fits the definition.** A constrained product is something your organization built for defensive security work that customers use without being able to direct the model or see its raw output. If customers can steer Claude themselves or read what it produces unfiltered, the product does not meet that description.

2. **Hold an approved CVP tier first.** The application becomes available once your organization has been approved for a CVP tier. Tier approval comes before the product application.

3. **Plan for the program's conditions.** CVP accepts constrained product applications for Defense Access, and these products require data retention.

4. **Submit in the Verification Portal.** The Verification Portal is where an approved organization files its constrained product application.

5. **Repeat for every offering.** Approval does not cover the organization's whole catalog. Each service or product you offer needs its own approval, so an organization with several offerings seeks approval for each of them.